A car dealership's listing writer was built on the Claude API a while ago and never touched again. Asked to cut spend, its developer starts looking at smaller model tiers.

An earlier question is whether the current model is a generation or two behind the newest one in its own tier. If so, the cheapest lever can be the model string itself. In Anthropic's published runs, the cheapest upgrade was often the new model at a lower effort setting.

The saving is not guaranteed. On a coding benchmark, Claude Fable 5.2 at its default effort cost more per solved task than Claude Fable 5.1, and on one research benchmark it cost less per task but scored lower. The developer should run the newer model on real vehicle listings at several effort levels, read cost per task and quality together, and treat the change as a full migration.